"A whole different league of usefulness" is how Ross McNairn described AI output that structurally understands the blueprint of what a good legal document looks like. He contrasted it with an average, homogenized non-disclosure agreement (NDA), which he called not that helpful. McNairn is CEO of Wordsmith, and Anthropic's case study on that company explains the standard involved: legal documents need precise formatting, specific language and contextual understanding, while existing solutions turned out "homogenized" documents that looked AI-generated.